**Do I get a preview before Claude sends a message through Supersei?**

Yes, according to the Supersei CRM listing in the Claude marketplace, which describes two different safeguards depending on the size of the action. For a single send or a single booking, the connector shows the exact text of the message or the exact time slot first. Bulk actions follow a separate rule: they are prepared as drafts, and they need a confirmed count before they proceed. If you ask for one WhatsApp message to one lead, you see the wording beforehand, and if you ask for an action across many leads, you confirm how many are involved.